A recruiting app sends every customer's requests to Claude under one key. If Anthropic flags a message, nobody can say which recruiter wrote it. Under Enterprise Frontier Safeguards (beta), a flag arrives as a Safety Case that lists message IDs, so the app needs a way to map those IDs to people.

Anthropic recommends storing the `id` of every Messages API response, which looks like `msg_...`, next to the app's own user ID. Starting early makes sense, since the log can only cover requests made after logging begins.

The app can also set `metadata.user_id` to an opaque ID. That value shows up again in the message's Transcript.

Transcripts expire, so the team should save a copy of any Transcript that it needs.